Making `claude-opus-4-8` the backup for `claude-opus-5-5` in Python takes one extra argument on the Claude client. The primary model stays in the request's `model` parameter, while each backup is a dictionary with a `model` key, listed in the middleware.

```python
from anthropic import Anthropic, BetaRefusalFallbackMiddleware

client = Anthropic(
    middleware=[BetaRefusalFallbackMiddleware([{"model": "claude-opus-4-8"}])],
)

response = client.beta.messages.create(
    model="claude-opus-5-5",
    max_tokens=1024,
    messages=[{"role": "user", "content": "How does SQL injection prevention work?"}],
)
print(response.model)
```

The printed value is the model that answered. The class doing the retry is `BetaRefusalFallbackMiddleware`, the Python SDK's implementation of the beta client-side fallback feature.